Refusals and fallback on Claude Platform, covering classifier-declined requests and retries on another model, support models from five families:

- Fable: `claude-fable-5-2`, `claude-fable-5-1`, `claude-fable-5`
- Mythos: `claude-mythos-5-2`, `claude-mythos-5-1`, `claude-mythos-5`
- Opus: `claude-opus-5-6`, `claude-opus-5-5`, `claude-opus-5`
- Sonnet: `claude-sonnet-5-6`, `claude-sonnet-5-5`
- Haiku: `claude-haiku-5-5`

Fable, Mythos and Opus contribute three models each, Sonnet two, and Haiku one. Server-side fallback, which is in beta, lets a developer name only permitted models.